**What's the `.into()` doing after image blocks in Rust Claude examples, and why doesn't the text line have one?**

It comes from the two forms of `MessageParam::user()` in the Anthropic Rust SDK (in beta). For a text-only turn, you give it a plain string:

```rust
let question = MessageParam::user("Hello, Claude");
```

For mixed content, you give it an array of blocks. A Rust array holds one type, so `ImageBlockParam` and `DocumentBlockParam` values get `.into()` to sit alongside the text. The text entry is written as `ContentBlockParam::text(...)` and needs no conversion:

```rust
let question = MessageParam::user([
    ImageBlockParam::from_url("https://example.com/photo.jpg").into(),
    DocumentBlockParam::from_file_id("file_abc123").into(),
    ContentBlockParam::text("How do these compare?"),
]);
```